# Subagents and workflows compared: `multiagent_20261001` in the Anthropic Terraform provider

Agents read through the `anthropic_beta_agents` data source of the Anthropic Terraform provider (public beta) have a `multiagent` attribute, null when the agent is single-threaded, whose schema includes a nested block named `items.multiagent.multiagent_20261001`. It holds three read-only attributes. `advisor` covers whether the session's primary thread can consult an advisor model, `subagents` covers whether the agent can spawn session threads, and `workflows` covers whether the agent can start workflow runs. The last two look alike once their `enabled` blocks are opened, but they describe different actors.

| | `subagents.enabled` | `workflows.enabled` |
|---|---|---|
| Parent setting asks | Can the agent spawn session threads? | Can the agent start workflow runs? |
| `inline_agents` (Attributes) | Whether the agent can define inline agents when it spawns session threads | Whether a run's plan can define inline agents |
| `predefined_agents` (Attributes List) | Saved agents that this agent can spawn as session threads | Saved agents that a run's plan can use |

Both `enabled` blocks have exactly these two read-only attributes, and both rest on one distinction between two kinds of agent. An inline agent is not saved. A predefined agent is a saved agent, and each one in a `predefined_agents` list is resolved to a specific version.

The difference lies in who uses the agents. Under `subagents.enabled`, it is the agent itself that defines inline agents or spawns predefined ones as session threads. Under `workflows.enabled`, it is the plan of a workflow run that defines inline agents or uses predefined ones.